The stop reason `requires_action` means "waiting on the client" in Claude Managed Agents (beta). It arrives in `event.stop_reason.type` on a `session.status_idle` event, and the right response is to keep streaming. In TypeScript the handler leaves the loop only for other stop reasons. The `loop:` label on the `for await` statement lets a `break` inside the `switch` exit the whole loop.

```typescript
loop: for await (const event of stream) {
  switch (event.type) {
    case "session.status_idle":
      if (event.stop_reason.type !== "requires_action") break loop;
      break;
  }
}
```